Five classes make up the Streaming category of the Zoom Video SDK for Linux, as listed in the API reference of the partner-built Zoom plugin for Claude. Broadcast has a controller, `IZoomVideoSDKBroadcastStreamingController`, and a viewer, `IZoomVideoSDKBroadcastStreamingViewer`. It also has two callbacks, one for video named `IZoomVideoSDKBroadcastStreamingVideoCallback` and one for audio named `IZoomVideoSDKBroadcastStreamingAudioCallback`. The fifth class serves incoming live streams and is called `IZoomVideoSDKIncomingLiveStreamHelper`.